Writing a prompt for a Sora 2 clip in QuickDesign starts with a scene description covering subject, setting, lighting and mood. Next comes the dialogue, in the form `The person says: "<verbatim quoted speech>".` The third line reads `No music score. No subtitles or on-screen text.` Last is `<aspect ratio> format.` This four-part order is the compact prompt skeleton that the QuickDesign skill in the anthropics/claude-plugins-community repository gives for Sora 2 Image-to-Video, slug `sora2-i2v`.